**I'm new to all this and my Drive is honestly a mess, with stuff everywhere. What are people supposed to use the Google Drive connection in Claude for day to day?**

The Google Drive listing in the Claude marketplace names four uses. It describes the connection as useful for finding project notes, for extracting data from spreadsheets, for preparing meeting materials, and for organizing files scattered across your Drive. That last one matches your situation directly. These uses draw on the abilities the listing describes: Claude can search your documents, even without the exact name, can read and analyze Google Docs, Sheets, Slides and PDFs, and can upload files to your Drive.